A portfolio operations manager has a set of extracted company financials waiting to be checked and released, and he wants to land in the right workflow every time. The Carta Investors plugin for Claude includes a command for this:

```
/portco-financials-and-kpis-review
```

The command opens a financials extraction session for review and publishes it. Its listing calls it a deterministic entry into the review route of the carta-portco-financials-and-kpis skill, which means that running the command leads to that specific route of the skill. In these names, "portco" is short for portfolio company and KPIs are key performance indicators. The manager should note that the command's description covers publishing as well as reviewing. It is available once he adds Carta Investors from the Claude marketplace.